**Q:** Remote video works fine in my Zoom Video SDK app on Windows through `user->GetVideoCanvas()`. I assume showing someone's screen share is the same idea, just with `user->GetShareCanvas()`?

**A:** That assumption is mistaken. Share subscription differs from video subscription, and the Zoom plugin's singleton hierarchy guide, in Anthropic's knowledge-work-plugins repository, flags the difference as critical. For a remote share, this call does not work:

```cpp
// WRONG - Don't use user->GetShareCanvas() for remote share!
user->GetShareCanvas()->subscribeWithView(hwnd, ...);  // Won't work!
```

The app must use the `IZoomVideoSDKShareAction` object that the SDK passes to the `onUserShareStatusChanged` callback. Inside that callback, where the example names the parameter `pShareAction`, the share canvas comes from `pShareAction->getShareCanvas()`, and `subscribeWithView` is called on that canvas.